**Making an encoded assertion readable**

An encoded JWT hides the values that a Claude Platform federation rule tests, so a rejected Workload Identity Federation assertion has to be decoded before you can set its claims beside the issuer and rule configuration. The job involves splitting the token on dots, taking the second part, base64-decoding it and parsing the JSON. A single `jq` command does all of that on the token held in `$JWT`:

```bash
jq -rR 'split(".")[1] | gsub("-";"+") | gsub("_";"/") | @base64d | fromjson' <<< "$JWT"
```